Some users want a Claude Team plan while leaving their own chats, projects and personal data where they are, with their individual subscription still running. That outcome is available: the team gets a new workspace, and nothing personal is moved into the Team organization. To get it, the user ticks "Keep your personal account separate" during team creation, before finishing the upgrade.